**Release status and platforms for Claude Managed Agents tools**

*A colleague told me these agent tools are generally available and only work on Anthropic's own API. Is that right? And which header do I send?*

Neither claim holds. Claude Managed Agents tools are in beta, and the beta header is `managed-agents-2026-04-01`. Three platforms offer them, each in beta: the Claude API, Amazon Bedrock and Claude Platform on AWS.

Amazon Bedrock has one gap to plan for, because the web fetch and web search tools are not available there. An agent on Bedrock that needs search can use AWS's Web Search Tool through Amazon Bedrock AgentCore Gateway.